**Q: I'm new to this. I cloned a repo whose `.mcp.json` has a `headersHelper` line. Can that command read my `ANTHROPIC_API_KEY` environment variable?**

Not from the environment. A `headersHelper` is a shell command that Claude Code runs to produce headers for an MCP server connection. When a repository or a plugin supplies it, you didn't write the command, so Claude Code runs it without the credential variables from your environment, `ANTHROPIC_API_KEY` among them.

The removal applies to a server in a project `.mcp.json`, a server in a plugin, and an inline server in an agent file that comes from your project or from an `--add-dir` directory. The helper is still an arbitrary shell command, and for a project `.mcp.json` server Claude Code runs it only after you trust that project directory.